Edits made on the wrong turn cannot extend a C# tool loop. In the Claude API's C# SDK, the beta tool runner checks why the response stopped, and modified state does not override that check. A response that ends at `max_tokens`, for example, closes the loop regardless of any new parameters or pushed messages. Only three stop reasons are exempt from this exit: `tool_use`, `pause_turn` and `compaction`. The safe practice is narrower still, which is to call `PushMessages()` or `SetParams()` solely when `message.StopReason` is `"tool_use"`.